If changes to an MCP app widget's HTML don't show up in Desktop, a full quit (⌘Q) followed by a relaunch is needed, and a window-close is not enough. This troubleshooting entry comes from `apps-sdk-messages.md`, a reference file in the `build-mcp-app` skill of Anthropic's `mcp-server-dev` plugin. It attributes the stale display to the fact that Desktop caches UI resources.